**Which everyday chat features can I restrict per role?**

*We'd like some staff to chat with Claude but not necessarily run code or search the web. Is it all one switch?*

They are separate capabilities. A custom role on a Claude Enterprise plan can grant or restrict each of these:

- **Chat:** access to chat on the web, desktop, and mobile apps.
- **Code execution and file creation:** running code and creating files in conversations.
- **Memory:** using memory across conversations.
- **Web search:** using web search in conversations.

A role can therefore grant Chat while leaving out the code and search capabilities. Each feature has to be enabled at the organization level first, and the role affects only members set to "Custom."